Hana leads a small team at a cosmetics brand. She wants what a review learns about their assistant to stay in the project, so later work need not rediscover it, and she wonders whether the backend's API key would be written down too.

Step 2 of `/review-commerce-agent`, from the commerce-builder Claude Code plugin (anthropics/commerce-agents), writes the agent map into the project's `CLAUDE.md` under this heading:

```markdown
## Commerce agent decision record
```

It uses the same fields that `/scaffold-commerce-agent` writes, among them role, language, systems behind each backend method, identity and credentials, sessions, checkout handoff for a shopping agent, approval surface and `require_host_approval` for a merchant agent, flows covered, and memory. Two other commands, `/add-commerce-flow` and `/author-commerce-evals`, read this record. As for the key, the record holds the auth mechanism, never a credential.